**Slash commands in Claude's Data plugin: how many, and which?**

Six. The Data plugin for Claude, a data analysis plugin in the Claude plugin marketplace, provides these commands:

```
/analyze
/explore-data
/write-query
/create-viz
/build-dashboard
/validate
```

Each covers one kind of task. `/analyze` takes ad-hoc data questions, and `/explore-data` profiles a dataset's shape and quality. `/write-query` produces optimized SQL with best practices. `/create-viz` makes Python visualizations, while `/build-dashboard` builds interactive HTML dashboards with filters and charts. `/validate` runs a quality check on an analysis before it is shared.